**Why did an organization invite link stop working?**

An organization invite link can be turned off, or it can be replaced by a new one, in which case the earlier link becomes invalid. The Claude Compliance API distinguishes these events in the activities listed by GET `/v1/compliance/activities`. A replacement that invalidates the previous link is logged as `org_invite_link_regenerated`, and disabling the link is logged as `org_invite_link_disabled`. The generation of a link has its own type, `org_invite_link_generated`.